clarity-data-export-window-limit, a skill in the Clarity Insights Skills - Automations.app plugin on the Claude marketplace, has two listed uses. It reviews an authorized, sanitized result from the Microsoft Clarity Data Export API, or it plans a secure, bounded aggregate export contract. Among the issues it diagnoses are UTC rolling windows, the three-dimension limit, quotas and the row cap.